**The structure of AI Fluency for Scientists**

Claude Academy's AI Fluency for Scientists (beta) is a structured program of 40 lessons that teaches scientists an AI-fluent approach to their work. It lasts about 3 hours and carries no completion badge. An individual lesson takes between 2 and 7 minutes, and most lessons are hands-on exercises carried out in Claude.

The lessons are grouped into six parts, in this order:

1. Lay the groundwork
2. Give AI the context and goals it needs
3. Build good habits for working with AI
4. Learn to work agentically
5. Find the edge of Claude's evolving capabilities
6. Set benchmarks for the progress that matters to you

The second and fourth parts each address a specific limit of ordinary AI use.

"Give AI the context and goals it needs" starts from the observation that AIs tend to answer generically when they lack context about your work. It shows what an AI has to know in order to be helpful, and how to make that context persist between sessions.

"Learn to work agentically" addresses a limit of chat. In a chat you direct every step, which means the AI saves you time only while you are present. Working agentically means handing over a whole workflow and knowing whether you can trust the result. Learners finish this part with a tested skill that does part of their work the way they would, and with an agent that reports on their field every week.